**Q: Our team runs Claude Code through Amazon Bedrock. Channels should work the same for us, right?**

No. Claude Code channels, the MCP servers that push messages, alerts and webhooks into a running session, are not available on Amazon Bedrock. They are also unavailable on Google Cloud's Agent Platform and Microsoft Foundry. The feature is in research preview, and it requires Anthropic authentication, meaning either claude.ai or a Console API key.

Two more conditions apply once you have the right authentication. Team and Enterprise organizations must explicitly enable channels before they can be used. You also need to keep feature-flag fetching on, because using channels depends on it.